The Scholar Gateway connector (Beta) by Wiley is commonly used in Claude for enhanced literature review during the planning of experiments and research plans. With it, a researcher can efficiently identify, summarize and evaluate relevant literature, either as individual articles or in aggregation. The insights that come back are cited. Since the Beta covers Wiley content only, a review done this way reflects Wiley journals and research databases.